Ingrid's export script at a recipe-planning startup crashes while summing Claude token counts. It adds up several numbers happily, then hits one value that turns out to be an object rather than a number.

The value is `cache_creation`, found in each result item of a Get Messages Usage Report response (`GET /v1/organizations/usage_report/messages`). It reports the input tokens used for cache creation, split into two fields:

```json
"cache_creation": {
  "ephemeral_1h_input_tokens": 0,
  "ephemeral_5m_input_tokens": 0
}
```

Its neighbors `uncached_input_tokens`, `cache_read_input_tokens` and `output_tokens` are plain numbers, which explains why only this field broke the sum. Ingrid changes the script to read `ephemeral_1h_input_tokens` and `ephemeral_5m_input_tokens` individually and writes them to two columns. The endpoint is part of the legacy Usage and Cost API, so new integrations should use `GET /v1/organizations/analytics/usage` in the Usage and Cost Analytics API.